At a trial site, a research nurse learns of an unforeseen, study-related incident that points to higher risk for participants, and she needs to know whom to tell and how fast. Section 8.4, as Anthropic's clinical-trial-protocol skill lays it out, calls this an unanticipated problem and gives three reporting lines. The sponsor is told within 24 hours. The IRB is told within the timeframe that the IRB itself specifies, typically 5-10 days. The sponsor determines whether FDA reporting is required.

Her written record has five parts: a description of the problem, an analysis of how it meets the criteria for an unanticipated problem, the actions taken to prevent recurrence, the impact on the research and on participants, and any protocol amendments or corrective actions implemented.